Adding a credential to a vault and listing a vault's credentials share one path, /v1/vaults/{vault_id}/credentials, and differ by HTTP verb. In the Anthropic Go SDK's beta API, the POST that adds one and yields `*anthropic.BetaManagedAgentsCredential` is `client.Beta.Vaults.Credentials.New`. The GET that yields `*pagination.PageCursor[anthropic.BetaManagedAgentsCredential]` is `client.Beta.Vaults.Credentials.List`. Pass the `vaultID` string after the context in either call.

```go
// newParams is an anthropic.BetaVaultCredentialNewParams
credential, err := client.Beta.Vaults.Credentials.New(ctx, vaultID, newParams)

// listParams is an anthropic.BetaVaultCredentialListParams
page, err := client.Beta.Vaults.Credentials.List(ctx, vaultID, listParams)
```